**Decision guide: when to load the what-if-the-stress-tester-built-this skill**

The skill `what-if-the-stress-tester-built-this` is the only skill included in "What If the Stress-Tester Built This," a plugin by Lex from SigmaStudioz that appears in the Claude marketplace on claude.com. The listing describes the plugin as running the worst day before a plan is trusted. The skill's own description says to use it "for pre-launch reviews of changes that can repeat an irreversible action during an outage." That sentence breaks into three questions that a team can ask about a change.

*Is the change still waiting to launch?* The skill is intended for pre-launch review, and its description says to load it before the feature in question is enabled.

*Does the change involve an action that cannot be undone?* The description specifies an irreversible action, which is one that cannot be taken back after it occurs.

*Could that action be repeated during an outage?* The concern that the description names is repetition while a system is down.

When all three answers are yes, the change fits the use that the skill describes.

The description also names cases directly. It says to load the skill before enabling automatic payment retries, before enabling repeated sends, and before enabling similar feedback loops. A feedback loop, in general usage, is a cycle in which the outcome of a process triggers more of the same process. The word "similar" shows that payment retries and repeated sends are examples, and that other loops of the same kind fall within the skill's stated scope.